**What the automatic copy leaves behind**

The automatic copy of earlier third-party sessions in Claude Desktop on 3P excludes connector sign-ins, files attached to Code sessions, and **Always allow** choices. App preferences such as the model, per-tool permissions, and notifications are excluded as well, so set them up again as needed. Version 20.12914.0 or later preserves two things: tools and connectors you turned off stay off, and tools set to ask keep asking. That preservation doesn't apply if the connector has another name in your organization's configuration.